A present state and a record of changes were both on offer to Claude Enterprise organizations in a beta dated November 5, 2026. For the record, the Activity Feed captured changes to attestations on the **Security posture** page, found in claude.ai **Organization settings**. For the present state, a call to `GET /v1/compliance/organizations/{organization_id}/security_posture` gave back the organization's current results. Together these made up the Security posture data in the Compliance API.